# How to give a Claude Code subagent its own worktree

Subagents that edit files in parallel can conflict. Claude Code avoids that by running them in separate git worktrees, which are working directories with their own files and branch.

**1. Turn it on.** Ask Claude to "use worktrees for your agents", or set `isolation: worktree` in a custom subagent's frontmatter. This file goes in `.claude/agents/`:

```markdown
---
name: refactorer
description: Applies mechanical refactors across many files
isolation: worktree
---

Apply the requested refactor across every affected file, then run the tests
and report the results.
```

**2. Check the starting point.** The subagent's worktree uses the same base branch as the `--worktree` flag. That means the repository's default branch, unless the `worktree.baseRef` setting is `"head"`.

**3. Know which instructions apply.** The instruction files the subagent starts with come from your main conversation, not from its worktree. In the default location under `.claude/worktrees/`, it also skips the `CLAUDE.md` file and `.claude/rules/` directory at the worktree's root while reading files there. This holds even when the worktree's branch has different versions of them.

**4. Look at what remains.** Once the subagent finishes, Claude Code inspects the worktree with git. Changed files, untracked files or new commits keep it on disk until it qualifies for the periodic sweep, Claude Code's age-based cleanup of subagent and background-session worktrees. With a clean `git status` and no new commits, Claude Code can remove it right away. A worktree made by your `WorktreeCreate` hook is the exception, and WorktreeRemove covers that case.